**Q: I'm budgeting for Claude Tag and figured I'd multiply a per-person price by our Slack headcount. Is that how it's charged?**

Headcount isn't the basis. Claude Tag, the Slack integration in beta on Team and Enterprise plans, is consumption-based, which means spend follows usage and not the number of people.

A Primary Owner or Owner controls that spend from the usage settings in the admin console. The same page includes usage analytics with a per-channel spend breakdown, so you can see how much each Slack channel accounts for. For your budget, note also that tagging @Claude in a channel is billed to the organization, while direct messages are billed to the individual's own Claude account.